**I attached to a running Claude Code background session and switched its model with `/model`. Now my new sessions use that model too. I thought it only affected that session?**

By default it does more than that. When you attach to a background session, meaning you enter its full conversation from agent view (`claude agents`, in research preview), `/model` switches that session's model. But a pick from the picker, or a typed `/model <name>`, also saves as your default for new sessions.

For a session-only switch, open the picker and press `s`. That switch persists if the session is respawned. Typing `/model` in agent view's dispatch input is a separate case: that choice stays with the window and isn't saved to a settings file.